"One flow per eval" is the scoping rule for evaluating a Claude-powered app. A flow is a single use-case or feature of the app, such as a classifier, a summarizer or an agent loop. The rule says to pick one of them and build the eval (inputs, runner and grading) around it alone. One app can easily hold ten things worth evaluating, and they need different inputs and different grading, so a grand unified benchmark is the wrong target.